**Q: Doesn't Claude Opus spend ages thinking about every request, even trivial ones? That's why I've avoided it.**

No. Claude Opus supports reasoning, which means it can give a quick response to a simple task or spend time thinking through a more complex problem. Opus, like Claude Sonnet, decides on its own how much reasoning a request needs. Claude Haiku 4.5 differs here: it reasons when you enable extended thinking with a token budget and doesn't make that decision itself. Opus still carries an overall trade-off of moderate latency and higher cost, so Claude Haiku remains the choice when you need the fastest possible responses.